# Code review: three sign-in edits to Claude Desktop managed configuration

The three edits below are independent, and each gets its own comment.

**Edit 1: replacing a deprecated spelling.**

```diff
- inferenceGatewayAuthScheme: "sso"
+ inferenceCredentialKind: "interactive"
```

Approved. Claude Desktop v2.26454.0 (2026-10-06) deprecated `inferenceGatewayAuthScheme: "sso"` and named `inferenceCredentialKind: "interactive"` as its replacement. No end date was set. As long as `inferenceCredentialKind` is absent, v2.26454.0 and later go on interpreting the old spelling as `"interactive"` after October 7, 2026. Releases older than v2.26454.0 stop reading it on that date, so those are the devices on which the old line fails.

**Edit 2: an AD FS identifier as the OIDC `resource`.** This is the JSON form of `inferenceIdpOidc`, trimmed to the edited field, with a made-up identifier:

```json
{ "inference": { "credential": { "oidc": { "resource": "urn:example:app" } } } }
```

Hold until the whole fleet has updated. Support for an identifier with its own scheme, such as an AD FS relying-party `urn:…`, came to `inferenceIdpOidc` and `inferenceGatewayOidc` in v2.9939.2 (2026-09-24), and the value reaches the identity provider unchanged. Earlier releases take only a web address, and on seeing this value they discard the complete sign-in object. Dropping the scheme is no workaround, because a schemeless value goes out as `https://<value>`.

**Edit 3: Microsoft 365 sign-in with the Windows account.**

```json
{ "authentication": { "microsoftAuthDefaultAccount": true } }
```

Changes requested. The key `microsoftAuthDefaultAccount`, added in v2.26454.0, is an enum and not a boolean. The placement under `authentication` is right for local-file or bootstrap JSON, but the value must be `enabled` or `disabled`:

```json
{ "authentication": { "microsoftAuthDefaultAccount": "enabled" } }
```